To have an API key ready before Claude needs it for a site that a Claude Science plugin uses, store it in advance. Team and Enterprise members need an Owner to enable **API keys for plugins** in **Organization settings > Capabilities** beforehand and to allow the site if it is still waiting. Then open **Settings > Capabilities** and choose **Manage** beside **Credentials**. Find the site, choose **Add key**, paste the key, and finish with **Save key**.